**Besides `run`, I see `checkpoint` and `events` subcommands in `axt-verify`. When is each one the right pick?**

Both are narrower checks on the Access Transparency transparency log (in beta).

`axt-verify checkpoint` stops at the log level. It verifies the checkpoint, the signed statement that commits to all entries so far, and proves the log grew append-only.

`axt-verify events FILE` is for events already in your hands, for example your own export or a sample from an auditor. It proves that every event in the file is still committed in the log under the current checkpoint. The Activity Feed isn't read and the state file isn't touched.